**The `references/` directory of a skill**

`references/` is the optional directory in a Claude skill for documentation meant to be loaded into context as needed, to inform Claude's process and thinking. The skill-creator guide in the plugin-dev plugin (anthropics/claude-plugins-official) lists its use cases as database schemas, API documentation, domain knowledge, company policies and detailed workflow guides. The files load only when Claude determines they are needed, which keeps SKILL.md, the skill's main file, lean. The guide's examples include:

```
references/finance.md    (financial schemas)
references/api_docs.md   (API specifications)
```